`"third_party"` is the `tool_info.type` value that Inference hooks (Claude Enterprise only) assign to a tool on a server Anthropic knows of, such as a connector or an MCP server. It carries no claim that Anthropic vetted the server. In the tool call frames sent to the organization's AI security server, some of these tools include `origin`: the scheme, host and non-default port of the server's URL. Private and local addresses, `localhost` included, can appear there. When `origin` is missing, the location is unknown, which is different from safe.